**Q: So when Claude Fable 5 got stuck on Base44's agent harness, an engineer had to show it where the fix was, right?**

No. As told in Anthropic's July 2026 customer story, Claude Fable 5 found the fix itself. It got stuck on a change to the harness behind Base44's in-app agent, reasoned that the same problem had probably been solved elsewhere in the codebase, went to investigate that part, and came back with the fix. Yoav Orlev, Base44's Head of Product, said: "This reasoning of 'this probably has been solved somewhere else, so I should go there to investigate' is something we haven't seen so often in other models." Earlier Claude models, when stuck on an error, would keep working the spot in front of them.